**What caused the connector user undercount in Get Connector Usage?**

*I know a fix shipped, but I'd like to understand which fields were wrong and why.*

Two fields in that Claude Enterprise Analytics API endpoint were affected: `individual_auth_distinct_user_count` and `managed_auth_distinct_user_count`. They left out users who used a connector in chats that the session counting change had reached. That change, announced November 20, 2026, was a new rule for when a chat in Chat and Cowork unified counts as a session.

The fix reported on November 23, 2026 was partial: for most organizations, the counts came to include most of the missing users. It covered data for November 19, 2026 (UTC) and later, without recounting earlier days. Expect values that can be higher, or a number where you previously received `null`.